# Questions and answers: evaluating a team plugin on a work laptop with Claude Code

**Can I run evals on a plugin I only installed?**
Yes. Give `claude plugin eval` the plugin's name as its target, as `name` or `name@marketplace`, or `name@skills-dir` when it is a skills-directory plugin. Claude Code reads the plugin and the cases in its eval directory in place or from the installed copy.

**Where do those results go?**
They are written relative to where you ran the command, under `./evals/results/`. Passing `--eval-dir` changes that to `./<dir>/results/`.

**I load a folder with `--plugin-dir` instead. What is the target?**
Append `@inline` to the name found in the plugin's `plugin.json`, and all of that folder's cases run. Claude Code v2.1.349 or later is required, whereas the command in general needs v2.1.269.

```bash
claude --plugin-dir ./src plugin eval my-plugin@inline
```

**I granted Bash and the runs were refused. Why?**
On a laptop that your organization manages, its managed settings may include a `sandbox` key that causes this. The error opens with `A shell tool (Bash or PowerShell) was granted but this machine cannot confine it (no sandbox backend on this platform, or it is not installed)`.

**How do I confirm that a managed setting is the cause?**
The full message then ends with `this machine's managed settings:` and the key, though the per-run progress line cuts that part off. Check the `NOTES` column of the summary table, where it looks like `sandbox.enabled is false`. If you used `--json`, open the JSON result and read the run's `error` field.

**What are my options then?**
Your administrator may be able to change the setting for your machine. Otherwise, run without the shell grant.